A web hosting company's status assistant checks 50 endpoints by asking Claude to call a health tool, reading the reply, and repeating. A full sweep is slow and fills the context with routine "healthy" messages.

This is a strong fit for programmatic tool calling on the Claude API. Using the code execution tool at `code_execution_20260120` or later, Claude writes one script that calls the health tool for every endpoint and prints only what matters.

Three workload shapes suit the feature well. The first is fan-out or parallel work over many items, such as those 50 endpoints or a lookup of 20 records. The second is large tool results that code can filter, aggregate or summarize before they reach Claude's context. The third is agentic search and retrieval, where repeated querying and result filtering make up most of the work.